Claude Enterprise and Team customers who want Claude inside their Slack channels can tag it there directly. The tagged assistant reads the thread, takes in the full context and responds in real time to what the team is discussing. Anthropic's name for this product is Claude Tag, and users invoke it by typing @Claude in Slack.